Soo-jin, a developer at a state technology office, pulls organization usage from the Analytics API into an internal dashboard. An organization admin complains that the dashboard disagrees with the Analytics page in their organization admin portal, and Soo-jin needs a reference to check against.

The **Analytics** page in the Claude for Government tenant admin portal (in beta) serves that purpose. For the same UTC days, an organization's requests, tokens, and any estimated spend there match its Analytics API totals. Soo-jin asks the tenant administrator to load the identical UTC dates and compares the organization's numbers with her API results.

The Analytics page in the organization admin portal is a different matter: it can show different figures, so a mismatch with that page does not prove her dashboard wrong.